**Two of our services fetch the same Claude API user profile. One sees `enforcement_actions` and the other doesn't. What would cause that?**

Compare the `anthropic-beta` headers that the two services send. When a request carries `user-profiles-2026-09-04`, or any earlier user profiles beta, the response omits both `enforcement_status` and `enforcement_actions`, the fields that describe Anthropic's open restrictions and bans on the profile. The service with the missing field is probably still sending one of those values.

The same header has a second symptom: in such a request, filtering the profile list with `enforcement_status[]` fails with a `400`.

Drop that beta value from the affected service's requests and the fields will be returned. Until you do, their absence says nothing about whether the profile is restricted.